**The old `Ctrl+E` command explanation on Claude Code permission prompts**

People who used Claude Code before v2.1.257 may remember pressing `Ctrl+E` while a Bash or PowerShell permission prompt was showing and getting a model-generated explanation of the command in question. That behavior belongs to releases prior to v2.1.257. `Ctrl+E` was only the default binding, and the keybinding action that displayed the explanation was named `confirm:toggleExplanation`.